The adaptive thinking type, written `thinking: {type: "adaptive"}`, is the setting for Fable, Mythos 5/5.1/5.2, Opus 4.6+ and Sonnet 4.6+ models on the Claude API. Models older than that group use a different form with a token budget. In the TypeScript SDK, the object sits beside `model` and `messages`, as in this streaming request to Claude Opus 5.6.

```typescript
const stream = client.messages.stream({
  model: "claude-opus-5-6",
  max_tokens: 64000,
  thinking: { type: "adaptive" },
  messages: [{ role: "user", content: "Analyze this problem" }],
});
```